**I've got a meeting with our attorney about bringing someone on as a contractor, and honestly I don't know what to ask. Does the claude-for-legal skill suggest anything?**

It does. The `worker-classification` skill in Anthropic's claude-for-legal employment-legal plugin gives non-lawyer users a brief to bring to an attorney when the classification call has not yet been reviewed by one. The brief's last item, "What to ask the attorney," suggests three questions. The first is whether independent-contractor (IC) status is viable for this arrangement. The second is whether restructuring through an agency or a vendor would remove the risk. The third is what contract terms are needed to support the classification.